**Q: I saw Better Stack in the Claude plugin marketplace. What is it for?**

The Better Stack plugin for Claude is described in its marketplace listing as "observability for AI agents." The listing names five areas that it covers: logs, metrics, dashboards, uptime and incidents. In practice, that means Claude acting as an agent can work with monitoring data held in Better Stack. The listing on claude.com shows the address mcp.betterstack.com and offers an "Add to Claude" button for setting the plugin up.